**Q: Can I script ultrareview in Claude Code? I need an exit code, machine-readable output, and control over how long it waits.**

Yes to all three. `claude ultrareview [target]` runs ultrareview non-interactively and prints its findings to stdout. The exit code is 0 on success and 1 on failure. Add `--json` to get the raw payload:

```bash
claude ultrareview 1234 --json
```

The timeout defaults to 45 minutes. Override it with `--timeout <minutes>`; for example, `claude ultrareview 1234 --json --timeout 60` allows 60 minutes.